When an organization's current Claude API limits are too low for its workload, it can ask for higher ones. The current values are visible in the Claude Console, at `https://platform.claude.com/spending/rate-limits` for per-minute rate limits and at `https://platform.claude.com/spending/spend-limits` for monthly spend limits. The steps for making the request appear in the Claude documentation under "Requesting higher limits".